Do you have to strip `nullable`, `x-order`, and similar non-JSON-Schema keywords before using Claude structured outputs? The answer depends on the route the schema takes. A raw schema retains them, and so does a tool with `strict: true`, which leaves removal to you; most such keywords otherwise cause a 400 error. The route that moves them into `description` for you is the Python or TypeScript SDK helper for JSON outputs. Claude 5.5 and earlier models follow some different rules and limits.